Claude-made home screen widgets in Claude for Android have a partial safeguard for sensitive information. Claude is told not to show passwords or bank, card, or government ID numbers in a widget. The instruction doesn't guarantee that none appear, because text that comes from a connected app (a connector) can still show one. The widgets are in beta on the Pro, Max, and Ultra plans.